**Getting 400s when replying to a response that mixed web search with my own tools. What do these messages mean?**

In a mixed `tool_use` response, the Claude Messages API leaves a server tool waiting while your code runs its client tools. A malformed follow-up fails with a 400 `invalid_request_error`, and the message points to the mistake.

If it includes ``but no `web_search` tool was provided``, your `tools` array no longer defines the waiting server tool. Resend the same array as before. That wording is for web search, and the name differs for other server tools.

If it includes `` `tool_use` ids were found without `tool_result` blocks immediately after ``, either a `tool_result` block is missing or text or other content comes before those blocks. Send a user message with only `tool_result` blocks, one for each client `tool_use` block.